Developers may lose the Code tab in Claude Desktop once their Claude Enterprise organization has the HIPAA configuration applied, since that step can switch the tab off across the organization. Where people rely on the tab, the person to ask is an Owner of the Claude organization. The Owner opens **Organization settings > Claude Code** at claude.ai/admin-settings/claude-code and confirms that the toggle labeled **Desktop** is turned on.